**Read-only clones break workshop memory**

Cloning anthropics/agent-sdk-workshop into a read-only location stops its memory system from working, because this Python workshop for the Claude Agent SDK saves memory to a file that sits beside the code. Running `chmod -R u+w .` from the repo root is the quick way to make the directory writable. The file involved is `memory_store.json`, and the message that reveals the problem is "memory_store.json: Permission denied".